Claude prompt caching is a prefix match, so an entry that is keyed to the filler word "warmup" is tied to text that real requests don't contain. A `max_tokens: 0` pre-warm therefore has to set its breakpoint before the placeholder user turn, by hand: put `"cache_control": {"type": "ephemeral"}` on the final block that the warm-up and the real request have in common, which is the system prompt or the tool definitions. The option that produces the filler-keyed entry, and should be left out of a pre-warm, is top-level automatic caching.